Two weeks before a trial of an AI tool begins at a property management company, the project manager realizes that the finance director and the operations director would each judge "it worked" differently. Anthropic's Enterprise AI Transformation Guide says to settle this first: before launching any pilot, establish concrete success metrics that stakeholders understand and accept. According to the guide, these metrics typically span four dimensions. Adoption covers how many users engage with the AI tools and how often. Efficiency covers time saved and productivity improvements. Quality covers whether AI outputs meet organizational standards. Satisfaction covers user experience and areas needing improvement. The project manager's task is to draft concrete measures under those four headings and get both directors to understand and accept them before the pilot starts.